`output_config.format` and two forms of `tool_choice` are off limits in a Claude API cache pre-warm, the `max_tokens: 0` request that writes the prompt cache in advance. The rejected `tool_choice` values are `{"type":"tool"}` and `{"type":"any"}`. Including any one of these three settings causes an `invalid_request_error`. The `effort` field of `output_config` is a different case: a pre-warm for adaptive-thinking traffic should send the same effort value as the real requests.